**Zoom Windows SDK: how to listen for meeting-wide AI Companion events?**

Write a class that implements `IMeetingAICompanionCtrlEvent` and register an instance on the `IMeetingAICompanionController`, the controller that holds the global AI Companion controls in the Zoom Meeting SDK for Windows. The partner-built Zoom plugin in Anthropic's knowledge-work-plugins repository names its class `AICompanionCtrlEventHandler` and registers it like this:

```cpp
AICompanionCtrlEventHandler ctrlHandler;
aiCtrl->SetEvent(&ctrlHandler);
```

That example class overrides five callbacks:

- `onAICompanionFeatureTurnOffByParticipant`
- `onAICompanionFeatureSwitchRequested`
- `onAICompanionFeatureSwitchRequestResponse`
- `onAICompanionFeatureCanNotBeTurnedOff`
- `onHostUnsupportedStopNotesRequest`

They cover a participant turning features off before the host joined, incoming toggle requests, responses to your own request, features that cannot be turned off, and a host client that doesn't support stopping Notes.